**How long trial records are kept: section 10.1.9.2 of the clinical-trial-protocol template**

Anthropic's anthropics/healthcare GitHub repository includes a clinical-trial-protocol skill, and one of its assets, FDA-Clinical-Protocol-Template.md, is a protocol template for Phase 2 and 3 trials funded by the National Institutes of Health (NIH) and run under an Investigational New Drug (IND) or Investigational Device Exemption (IDE) application. Section 10.1.9.2, "Study Records Retention", asks the protocol to specify how long the investigator keeps all records pertaining to the study. Where rules differ, the investigator should use the most conservative one, which means the rule with the longest period.

One such rule comes from NIH: grantees must retain records for three years from the date they submit the Federal Financial Report (FFR). The template's customizable example text supplies another. Study documents should be kept for a minimum of 2 years after the last approval of a marketing application in an International Conference on Harmonisation (ICH) region and until no marketing applications are pending or contemplated in an ICH region, or until at least 2 years have passed since clinical development of the study intervention was formally discontinued. Local regulations can require a longer period, and in that case the documents should be kept longer.

Destruction has its own conditions. The protocol should indicate whether permission is required before records are destroyed and who gives it. Under an IND/IDE, records should not be destroyed without the IND/IDE sponsor's agreement, and pharmaceutical companies that supply unapproved products should be consulted. The example wording reads: "No records will be destroyed without the written consent of the sponsor, if applicable." It also makes the sponsor responsible for informing the investigator when the documents no longer need to be retained.